**Q: My Claude Code `keybindings.json` has entries for `confirm:previousField` and `permission:toggleDebug`. Pressing the keys does nothing. Is my file broken, and do I need to remove them?**

Your file is fine. Claude Code doesn't respond to either of those two actions, so getting nothing from the keys is the expected result. Both `confirm:previousField`, a `Confirmation` context action, and `permission:toggleDebug`, a permission dialog action, are unbound by default.

Naming them causes no harm to the configuration: a `~/.claude/keybindings.json` that mentions either action remains valid, so you don't have to delete the lines. Changing them to another keystroke won't make them work, because Claude Code ignores the actions themselves.